Season-pass holders at a ski resort log in with their Claude accounts. The resort plans to move its login callback from `example.com` to `example.net`, a domain it hasn't used before, and the web lead asks whether that edit waits on Anthropic.

It does. For a live Sign in with Claude OAuth app (a beta service), this is the only redirect URI change that starts a review. A redirect URI is the address the browser returns to after sign-in. The trigger is adding a non-local URI that isn't under the proven domain of the homepage or of a registered redirect URI. Both the new URI and the homepage must be on a proven domain.

The change saves at once. People can usually still sign in during the review, but they see the homepage's hostname in place of the app's name and logo.